**Q: We already have Enterprise. How do we install the Claude for Financial Advisors plugin?**

With an Enterprise license in place, Anthropic's instructions are:

1. Open Cowork.
2. Find "Claude for Financial Advisors" in the plugin browser.
3. Install it.
4. Follow the guided setup to connect the firm's tools.

The marketplace is a second route, since the plugin can be installed from there as well. The plugin bundles advisor skills and connectors into a single install. It works with BlackRock, Charles Schwab, Addepar, Envestnet, iCapital, Orion, Wealthbox, Wealth.com and Zocks, and advisors choose which of these to connect during the guided setup.